A freelance developer named Tomasz opens the README that ships with Zoom's Meeting SDK package for Electron, hoping to learn which Electron release to install, and comes away more confused than before. He has not misread it. The troubleshooting notes in the Zoom plugin for Claude (partner-built/zoom-plugin in anthropics/knowledge-work-plugins) report that this README contradicts itself. In one place it mentions installing Electron `33.0.0`. The same README also says the sample app currently does not support Electron 10 or above. Version 33 is far above 10, so both statements cannot serve as guidance at once. The plugin lists this as the first item on its "Deprecated and Contradictions" page and advises Tomasz's kind of reader to regard the sample README's version text as inconsistent.